**Matching a skills path to its AI coding agent**

On macOS and Linux, `~/.cursor/skills/` belongs to Cursor, `~/.codex/skills/` to Codex, and `~/.cline/skills/` to Cline. Gemini CLI uses `~/.gemini/skills/`, Goose uses `~/.config/goose/skills/`, and VS Code shares `~/.copilot/skills/` with GitHub Copilot. Windows places the same paths under `%USERPROFILE%`, as in `%USERPROFILE%\.config\goose\skills\`. Agents not named here may keep skills elsewhere, and their own documentation is the place to check. These directories are the copy destinations for a manual install of `create-mcp-app`, the skill for scaffolding MCP Apps (interactive UI applications for the Model Context Protocol).